**I'm writing a log line for each person our script adds to an RBAC group through the Claude API. What does the success response look like?**

Anthropic's example of an HTTP 200 response from the Add RBAC Group Member endpoint (`POST /v1/organizations/rbac_groups/{rbac_group_id}/members`, Claude Enterprise organizations only) is this:

```json
{
  "created_at": "2024-10-30T23:58:27.427722Z",
  "email": "user@example.com",
  "rbac_group_id": "rbac_group_012rppKaSVsmTo6NqRDXQXNF",
  "type": "rbac_group_member",
  "user_id": "user_01WxYzAbCdEfGhJkMnPqRsTu"
}
```

Five fields appear in it. `created_at` holds a timestamp, `email` holds an email address, `rbac_group_id` and `user_id` identify the group and the User, and `type` has the value `"rbac_group_member"`. For a log line, the email, the two IDs and the timestamp are all available in that example.